`futures.ThreadPoolExecutor()` can run the background work of a Python async tool loop for the Claude Messages API. The loop starts a slow tool with `executor.submit` and stores the returned future in a dict keyed by the call's `tool_use_id`. A second dict holds an identifying input, which goes in the result if the call fails or is stopped.

```python
from concurrent import futures

executor = futures.ThreadPoolExecutor()
running: dict[str, futures.Future[str]] = {}
packages: dict[str, str] = {}

packages[tool_use_id] = package
running[tool_use_id] = executor.submit(run_tests, package)
```

Here `run_tests` is the slow tool's function.